The job-post-builder skill in Anthropic's Small Business plugin sets a five-stage default interview process for a mid-senior individual-contributor (IC) role at a larger company, suggested and confirmed when the user has no process yet. A recruiter's phone screen covers communication, baseline fit and logistics. The hiring manager interview covers scope, ownership and role-specific depth. A peer interview with a team member looks at collaboration and working style. A senior IC runs a skills or case exercise on relevant technical or domain depth. A final or culture interview with a skip-level or exec addresses values and long-term trajectory.